**Q: I set our gateway's OIDC settings as separate dotted keys in the managed config, one per field. Claude Desktop on 3P now shows "This server isn’t set up for sign-in." Dotted keys should be equivalent, right?**

They aren't. Claude Desktop on third-party (3P) expects one `inferenceGatewayOidc` value containing valid JSON, and splitting it into separate dotted keys is a known way to trigger `This server isn’t set up for sign-in`. That message almost always means `inferenceGatewayOidc` is missing or isn't valid JSON. Unable to read it, the app treats the LLM gateway itself as the sign-in server.

There are two ways to get a correct value. Re-export the configuration from the in-app configuration window, or copy the `.mobileconfig` example provided for the single sign-on configuration keys.